**`--admin` versus `--scope "org:admin"` in `ant auth login`: does the difference matter for organization webhooks?**

It does. Claude Platform's organization webhooks endpoints accept a token with the `org:admin` scope under one condition: the token is scoped to the default workspace or to no workspace. In the `ant` CLI, `--admin` adds `org:admin` to the scopes that a sign-in already requests. For webhooks, pass `--scope "org:admin"` in its place, which gets you a token that isn't scoped to a workspace. The trade-off is that a profile holding only `org:admin` can't call Claude or run your usual commands, so sign in under a separate profile name such as `webhooks`.